**Q: Our backend routes across several Claude models and platforms. My plan is to always send `role: "system"` in `messages`, catch the error, and retry another way. Sound?**

Don't use an error as the signal. Decide before building the Claude API request, using two inputs: the model ID and the platform you're calling.

If that combination supports mid-conversation system messages, append the operator instruction to `messages[]` as `{"role": "system", "content": "..."}`. Claude Opus 5.6 is a supporting model and needs no beta header, while Claude Sonnet 5 lacks the feature.

Where they aren't supported, put the instruction in a `<system-reminder>` block, which is text embedded in a user turn. Its caching profile is the same, though such text can be forged by anything that writes to user-visible input.